**Code review: managing session resources in Claude Managed Agents (Ruby SDK)**

A resource is an item attached to a Managed Agents session, such as a file or a memory store. The submitted script attaches a file to an open session, prints the resources, and detaches the file again.

```ruby
client.beta.sessions.resources.add(session.id, type: "file", file_id: file.id)

listed = client.beta.sessions.resources.list(session.id)
listed.data.each { |entry| puts "#{entry.id} #{entry.type}" }

client.beta.sessions.resources.delete(file.id, session_id: session.id)
```

**Comment 1: keep the return value of `add`.** The call is correctly shaped, with the session ID first and `type` and `file_id` as keywords. However, it returns a resource with an ID of its own, prefixed `sesrsc_`, and the script throws that away.

**Comment 2: not every entry has an `id`.** Reading `listed.data` is right, but a memory store entry in that list has no `id`. Skip it by comparing `entry.type` with the symbol `:memory_store`.

**Comment 3: the wrong ID goes to `delete`.** Detaching takes the resource ID as the positional argument, not the uploaded file's ID. The `session_id:` keyword is correct as written.

The revised version addresses all three:

```ruby
resource = client.beta.sessions.resources.add(
  session.id,
  type: "file",
  file_id: file.id
)

listed = client.beta.sessions.resources.list(session.id)
listed.data.each do |entry|
  puts "#{entry.id} #{entry.type}" unless entry.type == :memory_store
end

client.beta.sessions.resources.delete(resource.id, session_id: session.id)
```

The argument order differs between methods: `add` and `list` lead with the session ID, whereas `delete` leads with the resource ID.